Each brand at a cosmetics conglomerate has a workspace inside one Slack Enterprise Grid, and that Grid is already connected to Claude. A developer onboarding a new brand tries to add its workspace by hand and is turned away.

The refusal comes from Claude Tag read-only mode, part of the Claude Tag API (beta, Claude Enterprise organizations only). For workspaces and Grids, it refuses two manual actions: adding a workspace of a connected Grid by hand, and disconnecting a workspace or Grid in claude.ai.

The brand isn't stuck. Using Claude in a Grid workspace for the first time is allowed, and it sets the workspace up automatically. A different case arises if the company needs a brand-new connection to a workspace or Grid: making that connection is allowed while the mode is on, for an organization owner.